**Worked example: asking Claude Opus 5.6 one question from Java**

This example uses the Anthropic Java SDK to send a single user message to the model with id `claude-opus-5-6` and print the answer.

```java
import com.anthropic.client.AnthropicClient;
import com.anthropic.client.okhttp.AnthropicOkHttpClient;
import com.anthropic.models.messages.MessageCreateParams;
import com.anthropic.models.messages.Message;

AnthropicClient client = AnthropicOkHttpClient.fromEnv();

MessageCreateParams params = MessageCreateParams.builder()
    .model("claude-opus-5-6")
    .maxTokens(16000L)
    .addUserMessage("What is the capital of France?")
    .build();

Message response = client.messages().create(params);
response.content().stream()
    .flatMap(block -> block.text().stream())
    .forEach(textBlock -> System.out.println(textBlock.text()));
```

**Building the request.** `MessageCreateParams` holds the request and `Message` holds the reply. Both types come from `com.anthropic.models.messages`, the package that goes with `client.messages()`. The builder receives a model, a token limit written as the long literal `16000L`, and the user's text.

**Choosing the model.** The id is passed as a plain string on purpose. The SDK also has typed `Model.*` constants, but these lag behind model launches. The `.model(String)` overload accepts every model id, so it works whether or not a constant has been added.

**Sending.** `client.messages().create(params)` performs the call and returns the `Message`.

**Reading the reply.** A response's `content()` is a series of content blocks rather than one string. The `flatMap` step calls `block.text().stream()` on each block, which keeps the text blocks and drops the others. Each surviving text block then has its own `text()` method, and that value is what gets printed.